Once a lead has been assigned to Shahboz Ibragimov of Anthropic's Japan team, it still has to be qualified, placed in a category according to pre-set criteria, and given that category's defined next step, which could be a reply pointing to self-serve or a customized first email. The Salesforce lead record needs updating too, and a first-touch email has to be drafted from the knowledge base that his agents share. In the Claude Managed Agents fleet he calls the Nakama, described in October 2026, that work belongs to Sabaki, whose name means "handling."